You may have last quarter's excellent spreadsheet on hand and no written list of what makes it excellent. Try showing that file to Claude and asking it to analyze why the content is good, then rewrite the analysis as criteria. Starting from a real example this way often beats inventing criteria from nothing. The resulting markdown document can serve as the rubric that Claude Managed Agents (beta) requires for an outcome, the target result an agent iterates toward.